The File Types Reference in the Recording & Transcription guide of the partner-built Zoom plugin for Claude is a table of the file types that Zoom cloud recordings come in, each with its extension. It has six entries: MP4 (.mp4), M4A (.m4a), CHAT (.txt), TRANSCRIPT (.json), VTT (.vtt) and TIMELINE (.json). The guide's code examples read these type names from a recording file's `file_type` field.